To avoid keeping its own records, a catalog builder at a landscaping franchise checks the organization's activity history to decide whether it has already fetched a plugin's files. It keeps fetching some archives again.

The Compliance API Activity Feed is not a complete list of downloads made through the Plugins API (Claude Enterprise only; Enterprise Admin API key). It can record the download of a member-owned plugin's archive as a `claude_plugin_archive_accessed` event, but the Plugins API returns the files even if the feed records nothing. Downloads of an organization-owned plugin's archive are not recorded at all.

When an event does appear, it identifies the key (as `api_actor`), the plugin and its marketplace, the version, and the owning member by ID, with no names. Each repeated download can add another event. The catalog builder should store the plugin and version IDs it has downloaded itself.